It is tempting to expect savings from removing prompt instructions that the model never follows, but in a Claude app with a cached prompt those savings do not arrive. Ignored text triggers no extra actions, and cached text costs very little to carry. The evidence that an instruction is ignored comes from transcripts: count the artifacts it asks for, subtract the prompt's own occurrences of the marker, and see whether the result sits near zero. Text that fits this description is called dead weight.